The token report works, but the dollar report doesn't. A developer at a grocery-delivery startup, which uses Claude Models on Google Cloud (Anthropic managed), was given access to read usage and assumed that spend came with it.

On this platform, the beta Usage and Cost Analytics API guards its two endpoints with separate IAM permissions:

| Endpoint | IAM permission |
| --- | --- |
| `/usage` (token and request counts) | `usageAnalytics.list` |
| `/cost` (cost in USD) | `costAnalytics.list` |

Her identity holds only the first, so she asks her cloud administrator for `costAnalytics.list` as well. Both endpoints are available on Claude Models on Google Cloud (Anthropic managed), and both are reached through the organization-level base URL. She authenticates with Google Cloud credentials, which take the place of the Admin API key that a Claude Console organization would send.